A software developer receives work from two places: tickets in her company's tracker and issues assigned to her in the code repository. She wonders which of them Claude will consult when it refreshes her task list, and what happens on a machine where neither is reachable.

The `update` skill of Anthropic's productivity plugin tells Claude to check two kinds of task source. One is a project tracker such as Asana, Linear or Jira, used if an MCP connection to it is available. The other is GitHub Issues, used if she is in a repo, through this command:

```bash
gh issue list --assignee=@me
```

Claude is to fetch the tasks assigned to her that are open or in progress and compare them with `TASKS.md`, the plugin's task file. If no sources are available, the skill skips ahead to its next step, triaging stale items.